**Q: My agent waits on a slow build before each and every turn, never under 6 minutes. Keep the 5-minute Claude prompt cache warm with tiny requests?**

For that pattern, choose the 1-hour cache duration. Anthropic measured keep-alive requests, meaning `max_tokens: 1` calls that refresh the 5-minute cache, with a pause of 6 minutes or more before every turn. They cost more than the 1-hour setting on Claude Sonnet 5, Claude Opus 5, and Claude Opus 5.5.

Longer waits made it worse. On Claude Opus 5.5 the extra cost was:

- 6-minute pauses: 4% to 6%
- 20-minute pauses: 9% to 10%
- 45-minute pauses: 56% to 58%

Keep-alives came out ahead on Claude Opus 5.5 when just 5% or 10% of turns were paused, which is not your workload.